**Where a Claude Code skill's settings and instructions go**

To configure a skill in Claude Code, you separate its settings from what you want Claude to do. Settings such as the skill's name and description are written as YAML and fenced by one `---` line above and another below, at the very top of the file. Everything under the second `---` is Markdown that Claude reads as the instructions. The fenced YAML block is called frontmatter, and the file that carries both parts is `SKILL.md`.

```yaml
---
description: API design patterns for this codebase
---

When writing API endpoints:
- Use RESTful naming conventions
```